Cron starts its jobs with an almost empty environment, which a developer at a ferry-timetable app remembers while scheduling a recurring check of Access Transparency events. She looks for a command-line option that accepts the credential and finds none.

Anthropic's verifier for the Access Transparency transparency log (beta), `axt-verify`, reads the Compliance Access Key from one place: the `ANTHROPIC_COMPLIANCE_ACCESS_KEY` environment variable. It never takes the key from a flag or a file, so the scheduled job has to set that variable. The command to schedule is `run`, with the organization UUID in `--org` and a path in `--state`, where each run saves what the next one starts from.

```bash
export ANTHROPIC_COMPLIANCE_ACCESS_KEY="<your Compliance Access Key>"
axt-verify --org 25f6429a-3293-49bf-afed-cb312911554b \
  --state /var/lib/axt-verify/25f6429a-3293-49bf-afed-cb312911554b.state \
  run
```

The schedule should fire at least once a day, and an hourly interval is reasonable.